**Where exactly does a `tool_removal` block go? Can I send a text instruction along with it?**

For Claude's mid-conversation tool changes, `tool_addition` (offer a tool) and `tool_removal` (withdraw one) go in the `content` array of a `role: "system"` message, either alone or with `text` blocks:

```json
{
  "role": "system",
  "content": [
    {"type": "text", "text": "Weather lookups are closed now."},
    {"type": "tool_removal", "tool": {"type": "tool_reference", "name": "get_weather"}}
  ]
}
```

The change applies from that point onward. The message must meet the usual placement rules for mid-conversation system messages, and it can't directly follow a paused turn. The feature is in beta on models supporting such messages, like `claude-opus-5-6`, and requires the `inline-tools-2026-09-15` or `mid-conversation-tool-changes-2026-07-01` header.